Claude Opus 5.5 and Claude Haiku 5.5 both used about 105,000 input tokens when Anthropic ran its example legal summarization request on a sample sublease agreement. That works out to about 1 token per 2.8 characters. Anthropic's cost estimate takes this rate and applies it to a 300,000-character agreement, listing 108,000 input tokens per agreement for each of the two models.